Extra HTTP headers can be attached to model requests, and to requests bound for a Claude apps gateway, by supplying a command that outputs those headers in JSON form. The Claude Agent SDK for TypeScript gained this ability in release 0.3.341. The setting that holds the command is called `customHeadersHelper`.